**New roles in Claude centralized management?**

There are two: parent organization owner and parent organization admin. Both come with the admin console at admin.claude.com that centralized management gives to the parent organization, meaning the entity that represents a company across its Claude Enterprise and Claude Platform organizations. Anthropic announced them as part of the beta on November 5, 2026. These roles are additions. Each individual organization under the parent continues to keep its own members and its own roles.